**Q: Can I treat `stop_reason: end_turn` as proof that the agent finished its task? Claude Managed Agents, beta.**

You can't. That value covers two cases: the turn finished on its own, or a `user.interrupt` stopped it partway. Managed Agents has no interruption-specific stop reason, so both turns end with the same `end_turn`. A drain loop, or any client code that reads events until the turn ends, can't tell them apart from `stop_reason` alone. Record in your own state that you sent the interrupt, for example with a flag for that session, and check the flag when `end_turn` arrives before you count the work as complete.